If hosts in your environment reach external services only by way of a proxy server, that setup doesn't by itself rule out connecting private Model Context Protocol (MCP) servers to claude.ai. The containers that form the tunnel have to get outbound traffic to Anthropic, and they're able to send it through such an intermediary when it is an HTTP one. For the Claude Enterprise MCP tunnel stack, this option is the HTTP forward proxy, and its settings belong to the stack's network requirements along with hostnames and ports.